Why does PHP code that supplies its own tool results also have to add Claude's assistant message? The beta tool runner in the Claude PHP SDK normally appends a turn's messages automatically, but it skips that step for any turn in which its state was marked as mutated. Supplying custom results sets that mark, which makes the caller responsible for the assistant turn first and the user-role results second.

```php
$runner->pushMessages(
    ['role' => 'assistant', 'content' => $message->content],
    ['role' => 'user', 'content' => $toolResults],
);
```

The method that both adds the messages and marks the state is `$runner->pushMessages()`.